**Printing a reply from Claude in Rust**

Saying "Hello, Claude" and printing the answer takes four steps in Rust: make a client, describe the request, send it, and output the text. Because sending is awaited and the default HTTP client needs tokio, the steps live in an async function under `#[tokio::main]`, with `anthropic::Result<()>` as the return type. This is the starting pattern of the Anthropic SDK for Rust, now in public beta:

```rust
use anthropic::{Client, types::messages::{MessageCreateParams, MessageParam, Model}};

#[tokio::main]
async fn main() -> anthropic::Result<()> {
    let client = Client::from_env()?;
    let params = MessageCreateParams::new(Model::ClaudeOpus5_6, [MessageParam::user("Hello, Claude")], 1024);
    let message = client.messages().create(params).await?;
    println!("{}", message.text());
    Ok(())
}
```